"Mean runtime is down, so ship it," writes a teammate on a battery-modeling tool. The Claude Opus 5.5 agent had just been given a "time matters" sentence and a seconds counter, like `[elapsed 252s]`, appended to the newest `user` message before each Claude API request.

Check the per-task numbers first, because a few outliers can produce the entire average saving. In Anthropic's September 24, 2026, run on 70 internal research-level physics problems, the single Claude Opus 5.5 agent's average time fell 14% with those two changes. All of it came from one problem, where the agent without them ran code for about half an hour per attempt. Excluding that problem, average time was about equal either way.

Compute each task's time ratio between the two configurations and take the median. On the physics set, that typical-problem figure was 7% less time, alongside a score 3.0 points lower.